A community college teacher running a workshop for artists wants real examples of software made with an AI builder, drawn from different fields.

Anthropic's case study on Anything, a startup whose Claude-powered agent builds apps without the user writing code, gives several. Laurent, a French film director, launched Telefan, a streaming app with voice-driven discovery that helps people discover thousands of hard-to-find French TV films. A user with no engineering background built The Collective, a social app for making friends and meeting people in the Philadelphia area.

A third project was still in progress when the case study was written. Another Anything user was creating an AI radio station where listeners generate music through the ElevenLabs API and earn royalties when their tracks are played, with a discovery marketplace in development.